**Q: GKE 1.36.3-gke.1767000 still serves `v1alpha1`, so my Claude Managed Agents sandboxes are safe until 1.37, right?**

That isn't guaranteed. GKE does serve both versions of the Agent Sandbox API, `v1alpha1` and `v1beta1`, from 1.36.3-gke.1767000. Even so, Google warns that sandboxes not yet moved to `v1beta1` can stop working after an upgrade to that version or a later one.

Make that cluster upgrade yourself, at a time when few sessions are running. Then check what the cluster serves:

```sh
kubectl api-versions | grep agents.x-k8s.io
```

As soon as the output lists both versions, migrate each `cma-sandboxes` Helm release to `v1beta1`. The hard limit is GKE 1.37.2-gke.1325000, which removes `v1alpha1`. A maintenance exclusion keeps GKE from upgrading the cluster before you are ready.